A marketing operations analyst wants a dashboard for her company's Zoom account that shows and edits how people sign up for webinars, displays the account's domain lists and changes account options. Her engineer keeps searching for admin-level permission names for these calls and finds none.

The granular OAuth scopes reference (`granular-scopes.md`) in the partner-built Zoom plugin, in Anthropic's knowledge-work-plugins repository, lists only `:master` scopes for these endpoints. A scope is the permission string attached to a Zoom API call:

- Get an account's webinar registration settings: `account:read:registration_settings:master`
- Update an account's webinar registration settings: `account:update:registration_settings:master`
- Get account's managed domains: `account:read:managed_domains:master`
- Get account's trusted domains: `account:read:trusted_domains:master`
- Update options: `account:update:options:master`

No `:admin` form appears for any of the five, so each part of this dashboard is built on the `:master` scope shown.